**Custom CAs and key URLs for federation issuers**

TLS verification of a JWKS (JSON Web Key Set) fetch can use an optional custom CA in PEM format, reported as `ca_cert_pem`. The Anthropic Terraform provider shows that attribute in two places within `anthropic_federation_issuers`. One place also holds the JWKS endpoint as `url`, and it is named `jwks.explicit_url`. The other holds `discovery_base`, which has a value when the discovery URL is different from `issuer_url`, and it is named `jwks.discovery`.